**`limit` on Get chat messages**

`limit` is an optional numeric query parameter of Get chat messages in the Claude Compliance API. It sets the maximum number of results, with a minimum of 1 and a maximum of 1000. When a request leaves `limit` out, the endpoint returns the full result set in one response.

```
GET /v1/compliance/apps/chats/claude_chat_abc123/messages?limit=100
```